# Troubleshooting: turns, prefill, and headers in Claude API message requests

These entries concern the request fields of `POST /v1/messages/count_tokens`, the Claude API endpoint that counts a Message's tokens, and the related act of creating a Message.

**Symptom: creating a Message returns a 400 error, and the conversation ends with an `assistant` message.**
A final `assistant` message is called prefill: the response continues immediately from that text, which constrains part of the answer. An example is `{"role": "assistant", "content": "The best answer is ("}`. Not every model supports prefill, and on those that don't, creating a message that ends with a partial `assistant` response yields the 400. Remove the partial turn or choose a model that supports prefill.

**Symptom: two `user` messages in a row are treated as one turn.**
This is expected. Claude models are trained on alternating `user` and `assistant` turns, and back-to-back turns of the same role in `messages` are merged into a single turn. The same merging applies to consecutive `assistant` turns.

**Question: does `"speed": "fast"` need anything extra?**
It may. The optional `speed` parameter accepts `"standard"`, `"fast"`, or null, and `"fast"` turns on inference with high output tokens per second. Some models require the `fast-mode-2026-02-01` beta header when `speed` is `"fast"`, so check whether the chosen model is one of them.

**Question: is a missing version, profile, or workspace header the problem?**
The count_tokens endpoint treats `anthropic-version`, `anthropic-user-profile-id`, and `anthropic-workspace-id` as optional. When sent, each one is a string.